**Q: I've always assumed a Claude Code slash command only runs when a person types it. That's the default, isn't it?**

No, manual-only invocation is something you opt into. According to the command-development skill in Anthropic's plugin-dev plugin, the SlashCommand tool can call commands programmatically, and the frontmatter field that prevents this, `disable-model-invocation`, is a boolean whose default is false. To block programmatic calls, set it to true in the YAML block at the top of the command's Markdown file:

```yaml
---
disable-model-invocation: true
---
```

The skill recommends this setting whenever a command should only be invoked manually.